**Claude's connectors tab: adding PagerDuty**

**Claude's connectors** is the Claude Tag admin tab where the PagerDuty connector is added. The steps for an admin are:

1. Open **Organization settings > Claude Tag > Claude's connectors**.
2. Click **Add**.
3. Select **PagerDuty**.
4. Fill in the connect form with the API key and allowed website.
5. Click **Connect** to save.

The first credential saved for a service from this tab turns on immediately in every workspace and channel, so decide on its reach before the last step.